Why would a Python job that polls Claude Managed Agents events keep hanging although a timeout was configured? The configured value limits the wait for each chunk, not the total elapsed time, and any arriving byte starts the count again. A slow trickle of data thus keeps the read alive with no end. This is how both `httpx.Timeout(n)` and `timeout=(c, r)` in `requests` work. For raw-HTTP polling, a true wall-clock cap comes from the loop: record the start with `time.monotonic()`, compare against it as the loop runs, and bail out explicitly once the limit has passed.